Non-interactive mode, started with `claude -p`, and the Agent SDK are both examples of environments where Claude Code can't run its `/plugin` command, the one that opens the interactive plugin panel. Sending the command from such a place gets this reply:

```text
/plugin isn't available in this environment
```

The wording points to where the command was entered, so the location is the thing to change.